A user who wonders whether giving an AI assistant an inbox means background monitoring or self-initiated sending can find one plugin's answer in the Claude marketplace. No background watching of the inbox, no waking of the model and no sending without a request is what the listing states for Inkbox, whose assistant "acts only when you ask it to."